**Where Claude's sensitivity label block works**

The sensitivity label block, which Anthropic announced on November 18, 2026 as a public beta on Claude Enterprise plans, keeps Claude from reading Microsoft 365 files and email that carry chosen Microsoft Purview labels, on a best-effort basis. It works in the Microsoft 365 connector. It also works in Claude for Word, Excel, PowerPoint, and Outlook when members sign in with an account in the organization's Claude organization. Third-party platform setups have their own settings.